**The untrusted-input rule in Managed Agents**

The untrusted-input rule for Claude Managed Agents (beta) concerns the tools and credentials an agent holds while reading input you do not trust. Such an agent should have no tool on the `always_allow` permission policy that does any of the following:

- writes files
- runs commands
- changes records

Permission policies are set per tool through `permission_policy`, so check each tool separately.